Anthropic's Java SDK and Go SDK debuted together on December 17, 2024, as new official client libraries for the Claude API. Both were released in alpha. The Java SDK advanced first, moving from alpha to beta on January 31, 2025. On March 31, 2025, the Java SDK had its first stable release and the Go SDK moved from alpha to beta. Their repositories are `anthropics/anthropic-sdk-java` and `anthropics/anthropic-sdk-go` on GitHub.